# Questions and answers: a tool error keeps repeating in Claude Code

**Every request fails with a 400 error about a tool. Is the problem in my setup or in the conversation?**

Read the field in the message. `tools.N.custom.input_schema` refers to a tool definition, specifically the JSON Schema for its parameters, so look at your MCP (Model Context Protocol) servers. `tool_use.name` refers to a tool call stored in the conversation history.

**The message says `input_schema`. Which server is responsible?**

The error gives only the tool's position in the request. On Claude Code v2.1.216 or later, search each server's log for a line naming a tool whose input schema would be rejected, then remove or disable that server. If no log has such a line, turn servers off one at a time.

**Why does the schema error return on each request?**

Claude Code releases before v2.1.300 didn't resend the request without the rejected tool's parameters, so any request including the tool failed again. On those releases, run `claude update` in your shell.

**The message is `tool_use.name: String should have at most 200 characters`. Is the conversation lost?**

No. Before v2.1.281 the overlong name stayed in the history, which blocked even `/compact` and `--resume`. Run `claude update` and resume, and the updated version repairs the name when it loads the transcript.

**What happens to such a call on v2.1.281 or later?**

Claude Code shortens the name to 200 characters as the response arrives, and also when it loads a saved conversation. That one call fails with a `No such tool available` tool error, and the conversation continues without the API error.